**Briefing: EvenUp's use of Claude**

**Company.** EvenUp is a legal startup in North America. Its AI platform supports personal injury (PI) firms of every size, from solo practitioners to multi-state practices, across the case lifecycle. The founding idea is that a smaller firm should not mean a weaker case for the injury victim.

**Leadership view.** CEO Rami Karabibar said, "PI law presents some of the toughest challenges for AI." He added: "Claude Opus 4.8 delivers a new level of reasoning, reliability, and long-context performance. EvenUp adds PI data, domain expertise, and purpose-built workflows."

**Reported results.** Anthropic's case study on EvenUp lists these outcomes:
- Documents were drafted in minutes, down from 8 to 15 hours of skilled work per case.
- Case discovery responses took 30 minutes, down from 5 hours.
- Firms that presented the full damages picture with cited evidence saw settlement offers rise 300%.
- Drafts had 16% greater completeness and fewer missing records.
- At a national PI firm, a lead case manager said they were "seeing demand output that is 3x over what we've produced internally."
- An Oregon firm's drafting turnaround shrank from months to days, and its team reported that revenue grew 400% in one year.

**Cost control.** EvenUp tracks what every task costs, so a spike can be traced to its source within a day. Principal Machine Learning Engineer Emre Yamangil said, "Getting one case right is easy. Getting the hundred-thousandth case right at a cost a firm can actually afford is the hard part." He described cost as "something you engineer."